# Reviewing a cleanup plan for Claude projects

A colleague on a Team plan, where the owners have made memory available, drafted a plan for tidying up projects in the Claude apps. Each step below is followed by a review comment.

**"Split the big project in two, and let the new one use the old one's memory."**
This won't work. Each project has a separate memory. A project chat uses its own project's memory along with the user's memory from chats outside of projects, and leaves out memory from other projects.

**"Halfway through a test chat, switch memory off so the project isn't affected."**
The order is wrong. The "Memory" option in the "+" menu must be turned off before the first message goes out. It applies to a single chat, whether in a project or outside one, and a project chat started with it off doesn't use or add to the project's memory.

**"Archive the shared project to lock out former members."**
Archiving removes nobody and doesn't reset sharing permissions. Members, permission levels, and project knowledge all carry over and return unchanged on unarchiving. Access is revoked by removing the person in the project's sharing settings.

**"Archive everything old, then delete from the archive later."**
An extra step is missing. Deleting an archived project isn't possible until it is unarchived. After that, locate it on the Projects page at claude.ai/projects, click the three dots ("..." button) on the project's upper right corner, select "Delete," and confirm by clicking "Yes, delete."